**How do I disable thinking on Claude Opus 5.5 to save money? Does it work at `low` effort?**

It doesn't work at any level. Claude Opus 5.5 keeps adaptive thinking on permanently, and sending `thinking: {"type": "disabled"}` gets a 400 error regardless of effort.

To manage how much the model reasons and what you pay per request, use the effort parameter, which is the primary control on this model. This Python request picks a lower level and sends no `thinking` field:

```python
import anthropic

client = anthropic.Anthropic()

response = client.messages.create(
    model="claude-opus-5-5",
    max_tokens=4096,
    messages=[{"role": "user", "content": "List three uses of a message queue."}],
    output_config={"effort": "low"},
)
```

Test several levels on your own tasks before choosing one.